**The judge that grades outputs in my Claude eval isn't deterministic. I always assumed that was just a bit of harmless jitter, so can it go at the bottom of my audit notes?**

Move it up. A non-deterministic judge, meaning a grader that can score the same output differently from one run to the next, belongs among the high-severity flaws likely to make an eval's numbers actively misleading. It shares that group with infrastructure errors scored as failures, reachable ground truth, and a split selected by score.

The bottom of the report is for issues that add noise or limit generality without flipping conclusions, and a non-deterministic judge is not ranked there. When you raise it, say what you observed, explain why it could affect the decision at hand, and suggest one concrete change for the eval's owner to consider.